Archiving an OIDC federation issuer, meaning an external identity provider registered so that federation rules can trust it for workload authentication, produces an entry in the Claude Compliance API activity feed. The entry points to the issuer by its tagged ID in `federation_issuer_id`. Its type is `platform_federation_issuer_archived`, which can be passed to the `activity_types[]` filter:

```
GET /v1/compliance/activities?activity_types[]=platform_federation_issuer_archived
```